**Q: Full Claude price list, with caching and batch numbers. Where?**

On the Pricing page of the Claude Platform documentation:

https://platform.claude.com/docs/en/about-claude/pricing

It holds the complete price list, including the discounts for the Batch API and the prompt caching rates. Prices are quoted per million tokens (MTok). For Claude Haiku 4.5, input is $1 / MTok, output is $5 / MTok, Batch API requests are 50% off, and a cache read costs $0.10 / MTok. Look up each model separately instead of reusing those numbers, particularly for caching. The cost of a cache read varies by model: it is 10% of the base input price on Claude Haiku 4.5, 5% on Claude Opus 5.6 and 2.5% on Claude Fable 5.2.